`BetaMessageBatch` is the class of the batch object on the beta Message Batches path of the Claude Java SDK. A Message Batch is a set of Messages API requests that Claude processes asynchronously. The class is the `Beta`-prefixed counterpart of `MessageBatch`, which the non-beta path `client.messages().batches()` uses. Code working through `client.beta().messages().batches()` declares the batch with the prefixed type.

```java
// params is a BatchCreateParams from com.anthropic.models.beta.messages.batches
BetaMessageBatch batch = client.beta().messages().batches().create(params);
```